**Q: A streamed Claude turn that was using a server-side tool ended before finishing the job. How do I let it carry on?**

Check `response.stop_reason`. The value `"pause_turn"` is how the Claude API signals that a server-side tool reached its iteration limit. In a manual streaming loop written with the Anthropic Python SDK, you resume by adding the paused content to the history as an assistant message and making the request again:

```python
response = stream.get_final_message()

if response.stop_reason == "pause_turn":
    messages.append({"role": "assistant", "content": response.content})
    continue  # back to the top of while True
```

No `tool_result` user message accompanies this append. Place the check ahead of the branch that exits when a response has no `tool_use` blocks, so that a paused turn isn't mistaken for a finished answer.